**Shortening migrations from years to months**

Moving an outdated system such as one built on COBOL or SAS to a modern backend can be a multi-year project. Anthropic's guide to scaling agentic coding across an organization claims that such work can become a months-long initiative, and that teams across industries can carry out these migrations more easily. It credits the change to agentic coding tools, the AI systems that execute entire coding tasks with minimal human oversight.